Unlevered free cash flow can be written as `=E57+E58-E60-E62`, where E57 is NOPAT (net operating profit after tax), E58 is D&A, E60 is CapEx and E62 is the change in net working capital. Its inputs draw on a consolidation column that returns the active scenario's percentages: D&A is `=E29*$E$21`, CapEx is `=E29*$E$22`, and the working capital change is `=(E29-D29)*$E$23`, the revenue change times the NWC percentage. Scenario block row locations are to be confirmed and consolidation columns set up first. These formulas come from the dcf-model skill in Anthropic's anthropics/financial-services GitHub repository.